Claude already works well in a museum's exhibits channel on Slack, and the web developer wants that setup in Terraform without losing or retyping a single value.

Importing does this. With Anthropic's Terraform provider, the developer skips the resource block and writes an `import` block containing the channel's Claude Tag ID, which starts with `slch_` and differs from Slack's own ID:

```hcl
import {
  to = anthropic_beta_claude_tag_slack_channel.exhibits
  id = "slch_011CZkZmRt4vNq8sHbYw2KdX"
}
```

Next comes `terraform plan -generate-config-out=channel.tf`, which writes a resource block holding the stored settings to `channel.tf`. The developer reviews those settings and runs `terraform apply`, after which the `import` block can be deleted.

A hand-written block is riskier, because its first apply permanently clears stored settings that it omits. The Claude Tag API is in beta and available only to Claude Enterprise organizations.